**Q: Signing in from the AWS Console to apply for EFS. Which role do I pick?**

Pick Admin. On Claude Platform on AWS, an applicant for Enterprise Frontier Safeguards (EFS, in beta) needs the Admin role in the Claude Console, and you select it when you sign in from the AWS Console. One more requirement applies if your company has already linked Claude organizations in the Verification Portal, Anthropic's site for applying to programs: you must hold the Organization Admin role in each of them. Amazon Bedrock works differently, because access to EFS there comes through AWS.